The December 22, 2026 update to Claude Enterprise cost and usage reports had a side effect on two months of history. Because the reports began showing some costs during the month instead of after its close, totals for November 2026 and December 2026 could come back higher than in reports saved earlier. Nothing new had been charged. Anthropic's guidance was to request each of the two months again and replace the saved rows with the results.